**Q: Browsing the Claude API beta types, I keep seeing browser objects whose names end in "Config". What are those, and which action does each one go with?**

They are config override objects, and the beta Messages reference defines them per action in the browser toolset. Each type name mirrors the action that it applies to:

- `BetaBrowserHoldKeyConfig` holds the overrides for `hold_key`.
- `BetaBrowserHoverConfig` holds the overrides for `hover`.
- `BetaBrowserJavaScriptExecConfig` holds the overrides for `javascript_exec`.
- `BetaBrowserKeyConfig` holds the overrides for `key`.
- `BetaBrowserLeftClickConfig` holds the overrides for `left_click`.

These five are not the full set, since other browser actions such as `find` and `close_tab` have their own. A config object is a separate type from an action's input, such as `BetaBrowserHoverInput`.